After reading about the Claude API, a freelance developer wants Claude to produce weekly practice plans for a piano teacher's studio website. She has never opened the Claude Console and doesn't know where the credential for her code comes from.

She needs a Developer API key, the secret that lets code call Claude. Three moves get her to the creation dialog:

1. Go to the Claude Console at platform.claude.com and sign in. Since she has no account yet, she creates one.
2. Open the API keys page at `platform.claude.com/keys/api-keys`.
3. Click **Create key**.

One condition applies throughout: her role must allow key creation. From the dialog she names the key and chooses its settings. The Console then shows the full key a single time, so she copies it immediately.